After a week of edits to both the cloud resources and the agent's code, a platform engineer needs to know the order in which to roll everything out. He is adapting riv2025-long-horizon-coding-agent-demo, Anthropic's archived AWS re:Invent 2025 demo, which is no longer maintained. Its CLAUDE.md gives a full deployment sequence of five steps.

1. Run `make deploy-infra` if resources in the CDK stack, which defines the AWS infrastructure, have changed.
2. Build the Docker image and push it to ECR, since agent code and prompts ship inside the image.
3. Optionally run `make update-runtime-env`, needed when runtime environment variables changed.
4. Run `make reset` to clear agent state for a fresh run.
5. Run `make launch` to start a new session.

The last step has an alternative: he can let the issue-poller workflow, which looks for approved GitHub issues every 5 minutes, trigger the session.